**Turning a silent Python MCP tool into one that reports its progress**

A tool written with the MCP Python SDK that says nothing until it returns can be timed out by Claude Code during long work. Three edits make it report along the way. The function definition changes from `def` to `async def`. The signature gains a `ctx: Context` parameter, with `Context` imported. The body calls `await ctx.report_progress(...)` after each finished part.

```python
from mcp.server.mcpserver import Context  # edit 2: import

@mcp.tool()
async def install_on_tablets(version: str, ctx: Context) -> str:  # edits 1 and 2
    """Install a software version on all 12 tablets."""
    for tablet in range(1, 13):
        await install(version, tablet)
        await ctx.report_progress(tablet)  # edit 3
    return "All 12 tablets have the new version."
```

With these edits in place, the tool sends progress updates.